Agent updates in Claude Managed Agents (beta) are partial: the request needs only the fields being changed, and omitted fields keep their stored values. A new version of the agent is generated when the configuration changes. Two failure cases are worth planning for. The API rejects any update to an archived agent, and a request can fail with a 429 error when too many writes reach the agent at once.